# Case notes: staying faithful to the API in anthropic-sdk-typescript

Several rules in `CLAUDE.md`, the contributor guide of the anthropics/anthropic-sdk-typescript repository, keep hand-written material from drifting away from the real API. Four hypothetical cases show them.

**Case 1: a copied type.** A contributor retypes a response shape by hand. The guide prefers the generated type to a hand-written copy.

**Case 2: a list of field names.** A helper copies a fixed set of fields from a generated type. The better design passes through what it doesn't handle, which removes the need for a complete list of generated fields, variants or names. If the list stays and a missed member would cause a bug, for instance a new field dropped quietly, it needs a tripwire test, which fails when the spec changes the generated type but not the list. Where a miss causes no bug, no tripwire is required.

**Case 3: a stream fixture with `null` placeholders.** Fixtures are built from what the server sends. When the server omits a key, the stream fixture omits it too rather than setting it to `null`. Keys and IDs in fixtures stay obviously fake. If the contributor's cases vary only in input, they become one parameterized test, and any environment variable or other process state a test changes is put back.

**Case 4: an error message based on a bug report.** Someone wants to write "the API rejects X" after reading a user's report. A bug report is not enough, and neither is a third-party page. The claim has to be checked against the official API docs before it appears in an error message, a comment or a PR.